**I run Claude Code's self-hosted runner on Linux with `--base-dir` and `--hooks-dir`. Did 2.1.345 break anything there?**

It may have: the Claude Code 2.1.345 changelog marks a change to each of those folders as breaking. The first concerns who can edit a runner's `--base-dir` on macOS and Linux. Other sandboxed sessions can do so only if they start in that folder, or if they allow it in user or managed settings.

The second affects runners started with `--hooks-dir`. If that folder hangs or returns errors for 60 seconds, the runner itself or a session can now fail to start.